**After the KMS key exists: where to register it, and whether it can be automated**

*I've got my key sitting in AWS KMS. Where do I go to tell Claude about it? We'd honestly prefer not to click through a UI if there's another way.*

On Claude Platform on AWS, adding a customer-managed encryption key (CMEK) and attaching it to a workspace happen in the Claude Console, which you sign in to through AWS. The IAM principal you sign in with needs `aws-external-anthropic:AssumeConsole`, and you need the **Admin** role in the Claude Console.

The Console isn't the only route. Both the add step and the attach step can be scripted, using the endpoints that Anthropic's IAM actions documentation lists for Claude Platform on AWS.